An intermediate CA is not a valid certificate authority (CA) for an MCP tunnel in Claude Enterprise, where the required type is a private, self-signed root. The problem doesn't appear at upload, which completes without an error. It appears afterward: if the tunnel has no other CA, each request through it fails.